A ticket lands in the infrastructure queue of a construction firm: "Make an Azure key for our Claude bid estimator." The engineer who picks it up replies that the creation command has a blank labeled `<ORGANIZATION_UUID>` and nobody has said what goes there.

For customer-managed encryption keys (CMEK) with Azure Key Vault, whoever creates the key needs the Anthropic organization ID. It is the UUID alone, without the `org_` prefix, and it is written in lowercase in the key's organization tag:

```text
anthropic-org-<ORGANIZATION_UUID>=true
```

The estimator's developer can copy the ID from either of two places and paste it into the ticket:

- The Organization page in the Claude Console, at platform.claude.com/settings/organization.
- The **Organization and access** page under **Organization settings** in claude.ai.

Before sending it, the developer should check that no `org_` prefix came along.